The Wealth.com plugin for Claude, which serves financial advisors working on clients' estate planning, provides nine tools. Its Claude marketplace listing names them as follows:

- `find_client`
- `get_clients`
- `get_estate_risks`
- `get_estate_snapshot`
- `get_executive_summary`
- `get_extraction_result`
- `get_lookback_report`
- `list_documents`
- `upload_extract_document`